**The code execution tool has a date in its `type`. Is there one particular date that Agent Skills depend on?**

No single version is mandatory. Agent Skills on the Claude Messages API require code execution, and any current version of the code execution tool satisfies that requirement. The Agent Skills quickstart happens to use this entry:

```python
tools=[{"type": "code_execution_20260521", "name": "code_execution"}],
```

Skills also work with other current versions, `code_execution_20250825` being one example. If you choose a version other than `code_execution_20260521`, don't construct the string yourself. Take the tool `type` that is listed on the code execution tool page and put it in `tools`. The request's `model` also has to support the code execution tool.